`page.auto_paging_each` and `page.data` are two ways to read a list response in the Anthropic Ruby SDK. The Claude API paginates its list methods, so `data` holds only the items of the current page, and `page.data[0]` picks one of them. The iterator `auto_paging_each` yields items to a block and requests further pages when it needs them.

```ruby
anthropic = Anthropic::Client.new
page = anthropic.messages.batches.list(limit: 20)

first = page.data[0]
puts(first.id)

page.auto_paging_each { |batch| puts(batch.id) }
```